**Fetching a second page only when there is one, in Python**

A tool that displays Message Batches page by page has to check for more results before requesting them. With the synchronous Anthropic Python SDK client, that looks like this:

```python
from anthropic import Anthropic

client = Anthropic()
first_page = client.messages.batches.list(limit=20)

if first_page.has_next_page():
    print(f"next page details: {first_page.next_page_info()}")
    next_page = first_page.get_next_page()
    print(len(next_page.data))
```

An async version adds `await` before the list call and before the fetch. The check, the fetch details and the fetch itself come from `.has_next_page()`, `.next_page_info()` and `.get_next_page()`.